Milk-collection routes at a dairy cooperative are planned by an agent overnight, and the drivers need exactly one plan each morning. A missing plan leaves trucks idle, and a second plan sends two trucks to one farm. The developer has pencilled in 2:00 AM local time.

That hour is risky for a scheduled deployment, the Claude Managed Agents feature (beta header `managed-agents-2026-04-01`) that starts a session on a recurring cron schedule. Matching follows the local wall clock, so on a spring-forward day a nonexistent time like 2 AM is skipped, and on a fall-back day a repeated time fires twice.

When missed or duplicate executions are unacceptable, there are two fixes: schedule in UTC, or stay outside the 1-3 AM local window. The second option looks like this, at 11:30 PM:

```json
{"type": "cron", "expression": "30 23 * * *", "timezone": "America/New_York"}
```